**Floor layout contract: no layout on file**

The floor layout contract in the claude-for-manufacturing plugin (GitHub repository anthropics/claude-plugins-official) defines a `### Floor layout - <site>` section stored in the plant profile, which the `daily-production-report` skill reads at step 9a to draw a floor view of the machines. When the profile has no floor layout section at all, the skill skips the floor view and prints one line: "No floor layout is on file. Attach a floor plan (PDF or image) to set one up." Nothing else in the report changes.